Marit runs platform operations at a logistics firm, and her organization still has a key configuration left over from a pilot that ended months ago. She wants it gone from the organization entirely.

The Claude API handles this with the Delete External Key endpoint, which deletes an external key config. She sends an HTTP DELETE request with the config's ID in the path:

```
DELETE /v1/organizations/external_keys/{external_key_id}
```

One condition applies before the call can succeed. If any workspace still references this config, the Claude API rejects the request. A single remaining workspace is enough to block the deletion, so Marit can remove the pilot's external key config only once no workspace in the organization points to it anymore.